# Worked example: one IP range from creation to removal

This example follows one range on an organization's IP allowlist through the Compliance API activity feed (`GET /v1/compliance/activities`). The feed reports allowlist changes as `org_ip_restriction_created`, `org_ip_restriction_updated` and `org_ip_restriction_deleted`. The entries are trimmed to the fields under discussion.

**Step 1. The range is saved without being activated.**

```json
{"type": "org_ip_restriction_created", "ip_range": "192.0.2.0/24", "ip_range_active": false}
```

`ip_range` is the range that was added, and `false` shows that it was saved but inactive. The range is not enforced in this state. An active range is not enforced either while the IP allowlist is turned off.

**Step 2. The range is turned on.**

```json
{"type": "org_ip_restriction_updated", "ip_range": "192.0.2.0/24", "ip_range_active": true}
```

On an update, `ip_range_active` gives the state after the change. There is no `previous_ip_range`, because the addresses stayed the same.

**Step 3. The range is edited.**

```json
{"type": "org_ip_restriction_updated", "ip_range": "198.51.100.0/24", "previous_ip_range": "192.0.2.0/24"}
```

Here `ip_range` holds the new value and `previous_ip_range` the old one. `ip_range_active` is absent, since this change did not turn the range on or off. An update that is not about an individual range has no `ip_range` at all.

**Step 4. The range is removed.**

```json
{"type": "org_ip_restriction_deleted", "ip_range": "198.51.100.0/24", "ip_range_active": true}
```

The deletion names the removed range, and `true` says that it was active before removal. A value of `false` would mean that it had been saved but inactive.

Older history is thinner. Created and deleted activities recorded before `ip_range` and `ip_range_active` were added lack those fields, and older updates lack `ip_range`.